Suppose an employee's account belongs to your organization and to a partner organization, and both block other accounts in Claude Desktop. Wherever that account uses the app, the permitted set includes your organization, every organization on your **Allowed organizations** list, the partner, and every organization on the partner's list. Without such a shared account, the set is your organization plus your own list. These rules describe the Enterprise Admin Console's **Block other accounts after a member signs in** switch.